**Worked Example: Asking a Question of a Vector Store**

Suppose a fictional report, report.md, has already been split into chunks, and each chunk's embedding (its text converted to numbers) sits in a vector store named `store`. This is the state after three of the five steps in the Python implementation of retrieval-augmented generation (RAG) in the Claude Academy course "Building with the Claude API". Two steps remain.

The question is embedded first, with the course's `generate_embedding` function, which also embedded the chunks:

```python
user_embedding = generate_embedding("What did the software engineering dept do last year?")
```

Next comes the search. Passing `2` asks for the two most relevant chunks, and each result unpacks into a document and a cosine distance:

```python
results = store.search(user_embedding, 2)

for doc, distance in results:
    print(distance, "\n", doc["content"][0:200], "\n")
```

The loop prints each distance followed by the first 200 characters of the chunk. The course's run returns these matches:

| Rank | Chunk | Distance |
|---|---|---|
| Closest | Section 2: Software Engineering | 0.71 |
| Second closest | Methodology section | 0.72 |

Smaller distances signal greater similarity. Section 2 has the lower value, 0.71, so it is the most relevant chunk for a question about the software engineering department.

The course pictures the same mechanism with two-number vectors. A query embedded as "0.1, 0.89" goes to the vector database, and the database hands back the closest vector it holds, "0.295, 0.955". The call to `store.search` performs that kind of nearest-match lookup against the report's chunks.